**Q: oncall-kit card-declines example: why read individual decline reasons, and how many?**

Twenty. The fourth first check in the fictional card-declines triage reference in anthropics/oncall-kit, titled "Read declines honestly", says to sample 20 decline reasons from `logs`. Its reason is that issuer declines, gateway errors and the shop's own risk rejections "are three different incidents". The sample shows which kind is occurring, and the reference's correlation table sends each a different way. Issuer-decline codes dominating on one card network lead to support comms, risk rejections alongside a risk-rule change lead to a proposed rollback, and gateway 5xx errors alongside a checkout deploy get treated as a deploy problem.